**My worker finished a custom tool call for an old session. Can I open a fresh session and hand it that result up front?**

Not as a tool-result event. When a Claude Managed Agents session is being created, the agent hasn't taken a turn yet, so nothing exists for such an event to answer. For that reason `initial_events`, the list of events sent with the create request, rejects all three tool-result kinds: `user.custom_tool_result`, `user.tool_result` and `user.tool_confirmation`. It rejects `user.interrupt` as well, since no turn is underway to stop.

Only `user.message` and `user.define_outcome` are accepted at creation. Including any of the four rejected types fails the entire request, and you get no session.